A team deciding who should manage its Claude deployment on Google Cloud can set aside the question of mid-conversation effort changes, since the answer comes out the same either way. Ten models qualify, matching the Claude API: Fable 5.2 and 5.1, Mythos 5.2 and 5.1, Opus 5.6, 5.5 and 5, Sonnet 5.6 and 5.5, and Haiku 5.5. Both Claude Models on Google Cloud (Google managed) and Claude Models on Google Cloud (Anthropic managed) publish that list for per-message effort, in beta on the Messages API.